**Q: To start a Managed Agents session, can I send `user.message` with the instructions and `user.define_outcome` with the grading criteria? Seems like the best of both.**

Pick one. A Claude Managed Agents session is kicked off with either `user.define_outcome` or `user.message`, never both.

When the job is a single deliverable, such as a report, a dataset or a PR, `user.define_outcome` plus a rubric is the default. The rubric is a set of explicit criteria that can be graded independently. The harness grades the work against it and keeps iterating until the rubric passes. A useful criterion reads like "a CSV with a numeric `price` column per SKU" and not like "a good report."

`user.message` is the kickoff for other shapes of work, such as conversational sessions.